Up to five hashtags, search words, one call to action, a body and a first line make up the caption that one Claude plugin skill writes for Instagram, with the aim that it works before the "… more" cut. Often there is also a "Comment KEYWORD" ask, linked to a Saypage direct message automation. The Saypage plugin's marketplace listing describes this skill under the name instagram-caption.